Staged enforcement in Inference hooks, the Claude Enterprise feature that asks an organization's AI security server (its own or its vendor's HTTPS service) to allow or deny governed requests, rests on three controls. In shadow mode, verdicts on live traffic are observed and nothing is done with them. With a rollout percentage, inspection reaches only the fraction of requests that the organization chooses. Exclusions exempt members, under two conditions that must both hold: the member is set to **Custom roles**, and the member is assigned one of the chosen roles.